**Cloudinary connector: tool count and coverage**

The Cloudinary connector's page in the Claude marketplace lists 22 tools. Together they cover uploading assets (`upload-asset`), downloading them (`download-asset`), editing and deleting them (`asset-update`, `delete-asset`), listing content (`list-images`), working with folders (`create-folder`), asset relations (`create-asset-relations`), search (`search-assets`) and usage details (`get-usage-details`). Each name in parentheses is one example from its group, and several groups contain more than one tool.